`access_type="passthrough"`, a `name` and a nested `reference_id` can together describe a company that buys API access from you when you create its Claude API user profile in Python:

```python
profile = client.user_profiles.create(
    name="Example Corp",
    access_type="passthrough",
    external_user_details={"reference_id": "cust-123"},
)
```

Here `name` holds the company's name, and `reference_id` is a key inside the `external_user_details` dictionary. A user profile is the record to which that customer's requests are attributed. A company gets one profile, not one for each person there. For a customer that only uses your product, leave `access_type` out so that it defaults to `application`.